Overall latency for a Claude response has more than one component, and a developer may want to isolate the wait before any output exists. The measure for that specific interval, ending when the response's first token has been generated, is time to first token, abbreviated TTFT. Treating it as a part of latency follows the Claude documentation that the July 2, 2024 Claude Cookbook guide on retrieval augmented generation (RAG) used for its evaluation questions.